Which migration path applies depends on how an application reaches Claude. Code that calls the Messages API follows the Claude Fable 5.2 and Claude Mythos 5.2 migration guide, while an agent built on Claude Managed Agents follows the separate steps for moving an agent to a new model. In the agent case, look for `speed: "fast"` in the agent's `model` object and delete it. Then, if the agent has an advisor, update the advisor's own `model` value along with the agent's, choosing either `claude-fable-5-2` or `claude-mythos-5-2`.